**My instinct is to load every Agent Skill we have so the agent is ready for anything. Is there a downside?**

Yes: recall gets less reliable. Recall here means picking the relevant Skill for a query. Every active Agent Skill puts its metadata, the name and description, into the system prompt, where it competes for attention with the rest. When too many are active, Claude might not choose the right Skill, or might overlook relevant ones altogether.

As a general guideline, limit how many Skills you load at once. Find your own ceiling by measurement: run your evaluation suite to check recall accuracy as you add Skills, and stop adding once performance degrades.